# Leadership duties in MCP Working Groups and Interest Groups

The Model Context Protocol (MCP) community organizes collaborative work into two kinds of group. Working Groups (WGs) produce deliverables such as specification proposals and code, and Interest Groups (IGs) host discussion around a topic. SEP-2149, "MCP Group Governance and Charter Template", is a process proposal created on 2025-01-15 that assigns duties to the people who run these groups. It has Final status and records the design as accepted, so changes made after finalization are not reflected in it. A group's leaders are called Leads, or Facilitators in an IG.

## Duties shared by every Lead

Each Lead schedules and facilitates regular meetings. Agendas are set together with participants and published in advance, and meeting notes must be published within 48 hours. The Lead also maintains the group's documentation and keeps a members list and an access list in https://github.com/modelcontextprotocol/access. Recruitment is an active duty: Leads seek out and retain a broad, representative membership across organizations and perspectives.

## Additional duties of a WG Lead

A WG Lead drives proposals through the SEP (Specification Enhancement Proposal) process to resolution and triages the SEPs that fall in the group's scope area. Triage includes closing a SEP that does not fit the roadmap, provided the rationale is documented. The author of a closed SEP may appeal to the Core Maintainers, one of the org-wide roles on the MCP Contributor Ladder.

The roadmap itself is the WG Lead's to maintain. The remaining duties connect the group to the wider project. The WG Lead escalates blocked decisions to Core Maintainers with clear context, solicits feedback on the group's general direction from one or more Core Maintainers on a continuous basis, and provides quarterly status updates to the Community and Core Maintainer Group.